**`external_storage` events need two companions**

`external_storage.failed` and `external_storage.recovered`, from Claude API organization webhooks (beta), shouldn't be your sole way of noticing a problem with a customer-owned storage bucket. Add two habits: watch for objects arriving in the bucket while you send requests, and catch up on missed events at a regular interval. One gap shows the need. If writes fail and resume between two of Anthropic's daily checks, you might get neither event, and the bucket's `status.healthy` field doesn't change.